**Troubleshooting: an email says it is from Anthropic or Claude, and you have doubts or got no answer**

*Symptom 1: You received a promotional email about Claude and cannot tell whether it is real.*

Look at the sender's address and read how it ends. Anthropic sends all of its marketing emails from addresses ending in one of two domains, anthropic.com or claude.com. If a message presents itself as Anthropic marketing and its address ends in anything else, it does not match the way Anthropic sends marketing mail.

*Symptom 2: You replied to an Anthropic marketing email and heard nothing back.*

This follows from how the addresses are set up. Anthropic's official marketing addresses are outbound only, which means they exist for sending, and their inboxes are not monitored. Writing to the same address a second time puts another message into the same unwatched inbox.

*Symptom 3: You checked the address and are still uneasy about the message.*

Go to the Claude Help Center and open the "How to Get Support" guide. It lays out the options you have for further assistance, and it is where Anthropic points anyone who is worried about an email they received.

*Example*

Priya gets a marketing message from an address ending in claude.com. That ending is one of the two that Anthropic uses for marketing, so the sender fits the pattern. She still has a concern about the message and starts to type a reply, then stops, since no one monitors that inbox. She opens "How to Get Support" in the Claude Help Center instead and reads through her options for assistance there.